A legal operations manager compares a document count with the number of lines in a finished timeline and finds they don't match. She asks what counts as an event.

Step 3, "Extract events," of the `/chronology` skill in Anthropic's litigation-legal plugin identifies five kinds of dated events:

- **Email:** `[date] [sender] told [recipient] [subject/content]`
- **Meeting:** `[date] [attendees] met about [topic]`, per calendar entry or notes
- **Decision:** `[date] [decision-maker] decided [what]`, per a memorializing document
- **Filing / pleading:** `[date] [party] filed [motion/complaint/response]`
- **External event:** `[date] [thing happened]`, such as a contract signed, a product launched or a regulator acting

A document usually yields one event. Occasionally it yields zero, when it is undated or establishes no event, and sometimes several, as with a meeting summary covering several decisions.